Trust rules drive Workload Identity Federation, the Claude API feature for authenticating workloads through an outside identity provider. The workload presents a JWT that its provider has signed, Anthropic validates it against the rules configured in the Claude Console, and the response is a short-lived Anthropic access token bound to a service account in the organization. Three resources make up those rules: a service account, a federation issuer, and a federation rule. All three have to be configured before any workload can federate.